**Subagents in Claude Code: four changes from October 2026**

A subagent is a secondary agent that Claude starts through the Agent tool to handle part of a task. Three consecutive Claude Code releases changed how subagents are started, named, displayed and allowed to finish.

*Effort.* Version 2.1.292 (October 6, 2026) gave the Agent tool an `effort` parameter. With it, Claude runs a sub-agent at the effort level the user asks for, so a request can state how much effort a delegated job should get.

*Names.* The same release capped agent names at 256 characters. A longer agent name is rejected. Skills and plugin files are treated differently: when their `name` runs past 256 characters, it is ignored.

*Status lines.* On October 7, 2026, version 2.1.293 added `agentType` to the `subagentStatusLine` payload, the data that a subagent status line script receives. A script can read that field to tell custom subagent types apart, for example to label a reviewer differently from a test runner.

*Stopping.* Version 2.1.294 (October 8, 2026) dealt with `prompt` hooks on the Stop and SubagentStop events. Some of these hooks are phrased as instructions, such as:

```
Carry on if the build is broken
```

The release improved how hooks worded this way are judged, which made Claude less likely to stop early. The change lowered the likelihood of an early stop and was not described as a guarantee.

Running `claude --version` shows which of these changes an installation includes.